**I inherited a service that calls Claude through Microsoft Foundry with a key, and it returns `401 Unauthorized`. The person who configured it has left. Where can I see what the key is supposed to be?**

Open the Foundry portal, go to **Build** > **Models**, select the deployment, and view its **Details** tab. The API key is displayed there. Compare it with the value your service sends, because an incorrect key is the thing to verify when Claude in Microsoft Foundry answers `401 Unauthorized` or `Invalid API key`.

Should it turn out that the service authenticates with Microsoft Entra ID rather than a key, check instead that the access token is valid and unexpired.